**Q: Coordinator saved, workflows on. What does the Python call to start the Claude Managed Agents session look like if I want spending limited to $25?**

Pass the coordinator's ID, the environment and a budget. Here `orchestrator` is the coordinator agent and `env` is your environment:

```python
session = client.beta.sessions.create(
    agent=orchestrator.id, environment_id=env.id, async_tools={"type": "enabled"},
    budget={"type": "limit", "max_list_cost": {"amount": "2500", "currency": "USD"}},
)
```

The `amount` is in cents, so `"2500"` is $25, and writing `"25"` would set 25 cents. A session should have a budget whenever the agent has dynamic workflows on. No roster argument appears, because the roster is resolved from the coordinator's `multiagent` config. Managed Agents is in beta, and the SDK adds the `managed-agents-2026-04-01` header to this call automatically.